**Everything on the laptop is right, but uploads need an organization switch**

Marek's company is on a Team plan. His Claude Code version and settings meet the requirements for sending local files to a claude.ai integration, yet he can't attach a build log to a ticket.

One more step applies to file transfers to connectors (beta) on Team and Enterprise plans; a connector is an MCP server connected through claude.ai. An Owner has to turn on the **File uploads to connectors** setting at **Organization settings > Connectors** (https://claude.ai/admin-settings/connectors), so Marek should ask an Owner to do that. Some organizations can't use file transfers, and that is the thing to check if the Owner can't turn the setting on.

The setting has a limit that Owners should know about. It can't block uploads to Google Drive, Gmail or Microsoft 365, which use their own file tools.